**Q:** My query for untagged usage returned everything we spent. Then I noticed I had misspelled the tag key. Is that expected?

**A:** Yes. In the Usage and Cost Analytics API (project tag reports are in beta, header `analytics-usage-cost-2026-08-24`), an empty filter entry selects usage that has no value for a tag:

```
tags[claude_project][cost_code][]=
```

With the SDK or the `ant` CLI, you pass an empty string as the value instead. When the key is one that your organization hasn't created, the empty entry matches all usage, which is what you saw. The opposite happens with a real value on such a key: it matches nothing. So an unexpectedly complete or unexpectedly empty report is a reason to check the key's spelling.